# Choosing a Claude Tag prompt for monitoring work

Claude Tag handles dashboards and alerts in Slack in three ways, and the prompt you send selects which result comes back. Start from what the team needs.

## You want a regular status report

Choose the scheduled check. One message sets it up, and it posts each morning with a line for every service:

```text
@Claude every morning at 7, check the service dashboards and post one line per service: green, or what's off and since when.
```

## One alert has fired and needs a first look

Choose the single-alert diagnosis. Send it as a reply inside the thread where the alert landed:

```text
@Claude investigate this alert: when it started, what changed around then, and what you'd look at first. Post findings here.
```

The result is a first pass at diagnosing that one alert.

## You want diagnosis to begin without anyone asking

Choose the standing watch, set up as a routine:

```text
@Claude every two hours, check the alerting dashboard against its last state. For anything new, post when it started, what changed around then, and what to look at first.
```

This routine joins two jobs. It compares the dashboard with its last known state on a schedule, and it starts an investigation for any change it finds.

## How the two scheduled options differ

| Pattern | When it posts |
| :- | :- |
| Morning check | Every morning, including for services that are green |
| Standing watch | Only when something changed, not on every check |